A ceramics teacher has spent an afternoon with Claude building a simple page that lists her spring classes, and she now wants it on the web where her students can open it. She has never put anything online and doesn't know what comes after the page is written.

Nimbus Land, a plugin listed on the Claude marketplace, is meant for this step. According to its listing, she says:

```
Deploy this to Nimbus Land
```

Claude then puts the page online. The listing says the same sentence works for an artifact or a whole project as well as a page. Going live is only the first part of what it describes: after the deploy, Claude checks the result, debugs it and configures it.